The categorization round is the step taken when hill-climbing a Claude-powered app against a fixed eval has stalled. Its work is done by a fresh analyzer subagent, isolated in the same way as the analyzer used in ordinary rounds. The subagent takes every remaining failure in the train split, the cases that are read while iterating, and assigns it to a root-cause bucket. It reads each transcript far enough to tell which bucket applies.